`export ANTHROPIC_AUTH_TOKEN=...` places an admin token from Claude's `ant` CLI in your shell, and rerunning it is the first fix when requests start to return 401. The token is short-lived, and nothing renews it inside the variable. Running the line again gets a new token if the old one has expired:

```bash
export ANTHROPIC_AUTH_TOKEN=$(ant auth print-credentials \
  --profile admin --access-token)
```

If 401 responses persist, sign in again with the same `ant auth login` command that you used originally, then rerun the `export`.